Kwame, who coordinates adult evening classes, has read every lesson of Teaching AI Fluency on Claude Academy. He looks in his account for some mark showing that he finished and finds none. He wonders whether he has to request one from somebody.

What he is looking for is the completion badge, and it depends on the final quiz, which he has not yet taken. A learner who passes the Teaching AI Fluency final quiz has the completion badge added to their account. Passing means a score of 80% or higher on the quiz's 12 questions.

Kwame's next step is therefore to take the course quiz at the end of Teaching AI Fluency. When his score is 80% or above, the badge is added to his Claude Academy account, where he can view it.